# Output Files of a Managed Agents Session (C# SDK)

When an agent in Claude Managed Agents (beta) produces a deliverable, such as a script or a report, it writes the file to `/mnt/session/outputs/`. A C# application collects these files in two stages, and each stage uses a different part of the client.

The first stage is the listing, which belongs to the beta surface. `client.Beta.Files.List` accepts a `ScopeID`, and setting it to the session's ID narrows the result to that one session. `ScopeID` needs `Betas = ["managed-agents-2026-04-01"]` in the same call.

The second stage is the download, which goes through `client.Files.Download(file.ID)`, without `Beta` in the path. The object that it returns exposes its content through `ReadAsStream()`, and `CopyToAsync` moves the bytes into a local file.

```csharp
var outDir = Directory.CreateDirectory(Path.Combine("session_files", session.ID));
var files = await client.Beta.Files.List(new() { ScopeID = session.ID, Betas = ["managed-agents-2026-04-01"] });
await foreach (var file in files.Paginate())
{
    if (file.Downloadable != true) continue;
    using var download = await client.Files.Download(file.ID);
    await using var target = File.Create(Path.Combine(outDir.FullName, file.ID));
    await (await download.ReadAsStream()).CopyToAsync(target);
    Console.WriteLine($"{file.ID} {file.Filename}");
}
```

Three details of the loop matter. `Paginate()` supplies the entries for `await foreach`. The `Downloadable` test passes over any entry that is not marked `true`. The local name is `file.ID`, since `file.Filename` was picked by the agent or by whoever uploaded the file; the loop only prints that name.

Timing is the remaining concern. A session that has gone idle may still have outputs that the listing doesn't show, because they can take a few seconds to appear. If an expected file is absent, the application should request the listing again.